The third tenant-scope rule in Anthropic's Small Business plugin reads: "A missing data connector never falls back to a document store." It covers cases where there is no opportunity feed, no CRM or no ledger connected. Claude is given three alternatives: web research where a public source exists, an upload, or a question to the owner. The rule adds that a missing connector never means "look in Drive for something similar."